One turn can appear as several spans in a trace. This happens in Claude Managed Agents (beta header `managed-agents-2026-04-01`) when a session has async tools and the turn goes idle at `requires_action`. Counting these spans therefore won't always give the number of turns. The reason lies in how the OpenTelemetry turn span is defined: each one corresponds to a single period of `running`.